Members who are paused are not adopting Claude, which matters when a Claude Enterprise rollout is measured by usage. The way to keep people working is to set each group's spend cap according to typical usage. Rising spend then calls for a look at the deployment's settings as well as at the cap amounts. The place for that adjustment is the monthly review of spend caps and requests.